**When Claude proposes no change for a usage recommendation**

After you ask Claude Code to apply its usage recommendations, Claude may show no change for a particular row. That row is then yours to carry out by hand. The situation arises with rows like `25%  Trim ~/code/api/CLAUDE.md · 49k tokens per request`, whose ending is neither an `/effort` command nor `run` followed by a command: only some become steps in Claude's prompt, while others are skipped. The feature involved is the `f` fix shortcut in `/usage`, available from v2.1.305 for the recommendations on Pro, Max, Ultra, Team, and Enterprise plans.